If a purchase agreement lists a contract in its Required Consents schedule, that listing decides the contract's priority after closing, whatever its assignment clause says. Consent from the counterparty has to be obtained by a hard deadline, which is copied from the schedule into the tracker's `pa_deadline` field. The integration-management skill in the corporate-legal plugin of Anthropic's claude-for-legal enforces this with an override: any such contract goes to Tier 1 irrespective of its assignment mechanism classification.